**Total token usage of a Managed Agents session thread**

How many tokens has a session thread used over all its turns? In the Claude API's beta sessions API, Managed Agents represents that cumulative usage, accumulated across all turns of the thread, with a dedicated object. It is distinct from `BetaManagedAgentsSessionThreadStats`, which covers timing statistics. The object for cumulative token usage is `BetaManagedAgentsSessionThreadUsage`.